**Who owns the retry token when there are no workspaces**

A video-game studio generates character dialogue with claude-opus-5-5 on Amazon Bedrock. One service makes the first call, and a separate worker under a different identity handles retries of refused requests. The team is also considering Microsoft Foundry and asks whether the design carries over.

Fallback credit redemption, where a refusal returns a token that a retry on a fallback model redeems, is in beta on the Claude API, Amazon Bedrock (including bedrock-runtime), Claude Platform on AWS, Claude Models on Google Cloud (both Anthropic managed and Google managed) and Microsoft Foundry. Its beta header is `fallback-credit-2026-07-01`.

The split identity is the part to fix. Amazon Bedrock and Claude Models on Google Cloud (Google managed) have no workspaces, so the token is bound to the caller identity. The studio should send the retry under the same identity that received the token.